**How do I avoid a separate copy of huge folders in every Claude Code worktree?**

Fairly new to this. My dependency and cache folders are enormous, and I don't want one per worktree.

Use `worktree.symlinkDirectories`. It makes Claude Code symlink directories from the main repository into a worktree, so the large folders aren't duplicated on disk. It applies to worktrees created by the `--worktree` flag, the `EnterWorktree` tool, isolated subagents, and background sessions.

The value is an array of directory paths relative to the repository root:

```json
{
  "worktree": {
    "symlinkDirectories": ["node_modules", ".cache"]
  }
}
```

You have to opt in: when the key is unset, Claude Code symlinks no directories. It can go in user, project, local, or managed settings.